A products trader spends his mornings checking whether moving a cargo from one region to another would pay. He already works in Kpler and wants to see how much of that analysis he could run through Claude.

The Kpler MCP connector in the Claude marketplace includes six arbitrage tools, arbitrage being the trade on price differences between markets:

```
kpler_get_arbitrage_benchmarks
kpler_get_arbitrage_combinations
kpler_get_arbitrage_products
kpler_get_arbitrage_regions
kpler_get_arbitrage_timeseries
kpler_get_arbitrage_timeseries_rolling
```

Four of them are named for benchmarks, combinations, products and regions, and two return time series, one of them in a rolling form. Every one is read-only, so nothing he asks changes data in Kpler's systems. He phrases his questions in plain English instead of writing API calls or SQL.